**Two questions for every change: did it fire, and did it help?**

A round that gives an agent memory can disappoint for two separate reasons: the agent never wrote to memory, or it wrote and nothing improved. One eval score cannot tell those apart. The `/claude-api hillclimb` workflow for Claude-powered apps therefore counts how often the mechanism fired (memory writes, tool calls, artifacts produced) and reports the count separately from the score. An earlier probe of the wiring shows only that firing is possible. Evidence that it happened this round comes from that separate column, the engagement rate.